`group.type`, the `type` value nested under `group`, is where Anthropic's Admin API reports a rate limit's group type on API version `2026-10-21`. Three kinds of response use it: the organization rate limit list (`GET /v1/organizations/rate_limits`), the workspace rate limit list (`GET /v1/organizations/workspaces/{id}/rate_limits`), and the response to setting a workspace's limits. None of them includes the former `group_type` field on this version, and no error points out its absence. The query parameter named `group_type` is unaffected.